A product lead at a company that sells software to sales teams wants her customers to see where markets are heading without leaving her app. Her engineers are fully booked, and a large data project is out of the question this year.

This is one of the uses Crunchbase names for Crunchbase MCP, its Claude marketplace listing that brings private market data and predictive signals into AI tools and agents. Crunchbase says a builder can give customers foresight into market movements directly in the product, "without the engineering lift," which speaks to her staffing constraint. Crunchbase presents other uses as well: identifying high-growth companies, running diligence (the checking of a company before a deal) in seconds, and acting on opportunities before other firms catch on. All of these are Crunchbase's descriptions of what its product enables.